**Case comparison: two companies allow the same app differently**

A retailer and a logistics firm both subscribe to Claude Models on Google Cloud (Anthropic managed). In each company's Google Admin console, **Unconfigured third-party apps** (at **Security > Access and data control > API controls > Settings**) is set to something other than **Allow users to access any third-party apps**. With any such value, Google can block people who open the Claude Console where it would otherwise show them a consent screen. Both administrators therefore configure the app.

| | Retailer | Logistics firm |
| --- | --- | --- |
| Restricts Google services? | No | Yes |
| **Scope** | Top organizational unit, so everyone | Units that hold the people with `roles/claude.admin` |
| **Access to Google data** | **Limited** | **Specific Google data** |

**Retailer.** **Limited** gives the app unrestricted Google services only, and it is the choice for an organization that restricts none. The administrator changes nothing at **Scope**.

**Logistics firm.** Restricting Google services is a second reason that an administrator might have to allow the app, and it rules out the case that **Limited** is meant for. **Specific Google data** confines the app to the scopes that the administrator names, and all three of these must be named:

- `openid`
- `email`, also written `https://www.googleapis.com/auth/userinfo.email`
- `https://www.googleapis.com/auth/claude.api`

For **Scope**, this administrator clicks **Select org units** and **Include organizations**, checks each relevant unit, and clicks **Select**.

**The level neither chose.** **Trusted** opens every Google service to the app, restricted or not. The Claude Console asks for nothing beyond the three scopes above, but **Trusted** doesn't hold it to them, so that level is reserved for when both other levels are unusable.